The Node.js backend of a wedding venue directory needs a blurb for each venue, and nobody is waiting on the replies. Its developer would like to hand Claude the whole list in one call and pick up the text later.

In the TypeScript SDK, `@anthropic-ai/sdk`, that call is `client.messages.batches.create`, part of the asynchronous Message Batches API. It takes a `requests` array. Each entry has a `custom_id`, a label that the developer chooses, and `params`, which holds a Messages API request:

```typescript
import Anthropic from "@anthropic-ai/sdk";

const client = new Anthropic();

const messageBatch = await client.messages.batches.create({
  requests: [
    {
      custom_id: "venue-1",
      params: {
        model: "claude-opus-5-6",
        max_tokens: 16000,
        messages: [{ role: "user", content: "Write a blurb for a lakeside barn venue" }],
      },
    },
  ],
});

console.log(messageBatch.id, messageBatch.processing_status);
```

The returned object describes the batch: `id` is used to retrieve it and read its results, and `processing_status` reports its state.